**Q: Which model and token limit does the Claude Cookbook's basic RAG code use to write the answer?**

It uses `claude-haiku-5-5` with `max_tokens=2500`. In the Claude Cookbook's retrieval augmented generation (RAG) guide, published July 2, 2024, the function `answer_query_base` sends `prompt` (the question plus the retrieved context) as a single user message through the Anthropic Python SDK:

```python
response = client.messages.create(
    model="claude-haiku-5-5",
    max_tokens=2500,
    messages=[{"role": "user", "content": prompt}],
)
return get_text(response)
```

What comes back to the caller is the response's text blocks joined into one string by this helper:

```python
def get_text(response):
    return "".join(block.text for block in response.content if block.type == "text")
```

The guide's published metrics come from a recorded run that used Claude 3 Haiku for generation, so expect different absolute values on current models.